Two refused requests sit side by side in the logs of a pharmacology flashcard app running on `claude-opus-5-5`. In one, the model stopped before writing anything. In the other, it wrote half a card and then declined. Both were rescued by a backup model, and the developer wants to know whether the two refusals cost the same.

They follow different rules under server-side fallback, the beta Claude API feature (header `server-side-fallback-2026-07-01`) that retries a refused request on another model. The timing of the decline decides the billing:

- An attempt that declined partway through its output is always billed.
- An attempt that declined before any output is billed only if its category is one of the billed categories.

The half-written card is therefore charged at `claude-opus-5-5` prices. For the other attempt, the developer checks `trigger.category` on the `fallback` block that follows it.